AWS Marketplace serves as the billing channel for Claude Platform on AWS, the Claude offering that Anthropic operates and customers use through an AWS account. Both the subscription and its billing are managed there, at aws.amazon.com/marketplace. For an organization moving over from Amazon Bedrock, AWS remains the invoicing party, but the channel changes from a native AWS service to the Marketplace. Negotiated discounts and Marketplace private offers do not transfer automatically between Bedrock and Claude Platform on AWS, so commercial terms are set up with an Anthropic account representative.